**Q: I'm new to AWS and just deployed Anthropic's riv2025-long-horizon-coding-agent-demo. What do I need so that container logs and the heartbeat reach CloudWatch?**

According to the LEARNINGS.md file of this archived AWS re:Invent 2025 demo, CloudWatch Logs work only after two fixes. The first is `logs:*` IAM permissions. The second is adding the `-DEFAULT` suffix to the log group name in the OTEL config, the settings that say where container logs are exported. AWS Bedrock AgentCore creates the log group under this name, where `<RUNTIME_ID>` stands for your AgentCore runtime ID:

```
/aws/bedrock-agentcore/runtimes/<RUNTIME_ID>-DEFAULT
```

The heartbeat is a separate signal that goes to CloudWatch Metrics. It relies on the `cloudwatch:PutMetricData` permission in the CDK policy.